Before anything is written, the two developers of a crossword app want a house style for labeling the capabilities they will give Claude. They need labels for test work, for docs, for database upkeep, for PDFs and for spreadsheets, and each label should say what activity is inside.

The capabilities will be Agent Skills, folders with a `SKILL.md` file whose frontmatter has a `name` field. Anthropic suggests considering gerund form for these names, meaning a verb plus -ing, because it clearly describes the activity or capability that the Skill provides. Good examples match the team's five needs:

- `testing-code`
- `writing-documentation`
- `managing-databases`
- `processing-pdfs`
- `analyzing-spreadsheets`

The same pattern extends to the app's own work, for instance `checking-clues`. Gerund form is a suggestion, while the character rule is a requirement: `name` takes only lowercase letters, numbers and hyphens.